**`pasted_content` on `SDKUserMessage` (TypeScript Agent SDK)**

`pasted_content` is an optional field of the user input type `SDKUserMessage`, available in Agent SDK v0.3.277 or later. It carries material that the user pasted into your prompt UI instead of typing. Supply one entry per paste, either a string or an array of content blocks. Claude Code places each entry's text after the typed text, keeps the order, and may wrap each paste in `<pasted_content>` tags. Only text blocks count, so images and documents go in `message.content`. When entries plus their content blocks exceed 1,000, the entire field is ignored.

```typescript
const message: SDKUserMessage = {
  type: "user",
  message: { role: "user", content: "Explain this error" },
  pasted_content: ["TypeError: undefined is not a function"],
  parent_tool_use_id: null,
};
```